**User sign-in: the final step of a Claude Desktop migration**

Signing in is the last of the steps that move Claude Desktop to the Enterprise Admin Console. Each user signs in to Claude with their work email address and then restarts the app. On a device that was configured inside the app, the user signs out and chooses the Anthropic sign-in option.